`middleware=[first, second]` registers two middleware on an Anthropic Python SDK client. In every language, all of the middleware are passed when the client is created, using these forms:

| SDK language | Syntax |
|---|---|
| Python | `middleware=[first, second]` |
| TypeScript, Ruby | `middleware: [first, second]` |
| C# | `Handlers = [first, second]` |
| Go | `option.WithMiddleware(first, second)` |
| Java | `.addInterceptor(first).addInterceptor(second)` |
| PHP | `'middleware' => [$first, $second]` |
| Rust | `.middleware(first).middleware(second)` |

Here `first` and `second` stand for middleware, the code that runs around each request and response.